The parts of a model ID around the model's name, such as `eu.anthropic.` in `eu.anthropic.claude-opus-5`, tell Claude Desktop on third-party (3P) which region or gateway route the model belongs to. The app reads these parts when it moves work to another model from the administrator's `inferenceModels` list. In Claude Desktop 20.10192.0 or later, such a move can happen when a model is overloaded or fails, or when it has left the list, and the app doesn't ask the user first.